**Q: I've got a free afternoon and want to learn how Claude's thinking fits together with tool calls. What would I actually build, and what should I set up beforehand?**

Work through Anthropic's tutorial "Build an agent that thinks across tool calls." You end up with a small inventory agent that answers questions about a shop's stock by looking up product and supplier records through a single tool, `get_record`. The agent reasons between tool calls and carries that reasoning from one turn into the next. Along the way you see where thinking appears in a tool loop, what to send back and what it costs.

Setup is two items: the SDK for your language and a credential for the Claude API. The Python version runs on `claude-opus-5-6`, and the stock records are made up.